**I figured a variance prompt only has to say "compare actuals to budget." Why would I bother telling Claude Cowork a cutoff or who's reading?**

Those two details shape the draft. A cutoff such as "10% or $50K" is your materiality line, the size of movement worth explaining. With it in the prompt, the narrative from Claude Cowork covers the lines that matter and skips the rest.

Naming the audience tells Claude who's reading. Ask for commentary for leadership and the same numbers are written up with less line-level detail and more interpretation than an audit version would have. One phrase can carry both: "for every line that moved more than 10% or $50K explain what moved and why, in plain English for a leadership audience."